**Q: Since the audit is Phase 1 of the "Picking the Right Model" workshop, I assume attendees do it live first and then take the model sweep home?**

It's the reverse. In this Code with Claude workshop, Phase 1, the audit of an eval suite for reliability problems, is the take-home: attendees are meant to point it at their own eval suites after the conference. Phase 2, the sweep of an eval across models and the extended thinking and effort settings, is the live exercise built together in the session. The workshop's README explains why the audit still matters: "A sweep is only as trustworthy as the eval underneath it."